**Files API (beta), Claude API: operations**

The beta Files API is a part of the Claude API that provides five operations: Upload File, List Files, Download File, Get File Metadata and Delete File. All five sit under the `/v1/files` path. Upload File and List Files use that path as it stands, while the other three add a `{file_id}` segment that identifies one file.

```http
POST   /v1/files
GET    /v1/files
GET    /v1/files/{file_id}/content
GET    /v1/files/{file_id}
DELETE /v1/files/{file_id}
```

In order, these lines are upload, list, download, get metadata and delete.